**Tool calls that `tool.call` and `tool.check` hooks never see in Claude Code**

Some tool calls, advisor tool calls among them, are run by the Claude API during a request and not by Claude Code. A mod that watches tools through `tool.call` or `tool.check` hooks therefore misses them, since neither event fires. They can be seen in a `turn.step` hook, on the finished result that `yield* next(e)` evaluates to. On Claude Code v2.1.290 or later, look at `result.serverToolUses`, and expect it to be missing whenever the response contains no calls of this kind.